A new hire at a coffee roastery reads the Python service behind the roast-profile agent and is puzzled. The line that checks incoming notifications takes a body and headers, yet no key appears anywhere in it. She starts hunting for a parameter to add.

None is needed. The service is a worker for a Claude Managed Agents self-hosted sandbox (tools execute on the roastery's own server), woken by webhook. In the Python SDK, the client reads the signing key for `client.beta.webhooks.unwrap()` from the `ANTHROPIC_WEBHOOK_SIGNING_KEY` environment variable:

```python
import os
import anthropic

environment_key = os.environ["ANTHROPIC_ENVIRONMENT_KEY"]
client = anthropic.AsyncAnthropic(auth_token=environment_key)

# in the handler
event = client.beta.webhooks.unwrap(raw.decode(), headers=headers)
```

Two values are in play. The environment key, generated in the Console on the environment page, is passed as `auth_token`. The signing key is set in the process environment and stays out of the `unwrap()` call.